New court filings in matters that belong to the active portfolio are picked up on a schedule by an agent in the Litigation Legal plugin for Claude. After pulling the filings, it computes candidate deadlines and checks them against the history and deliverables of each matter. The listing names this docket-monitoring agent docket-watcher.